The job-post-builder skill is one of the skills in Anthropic's Small Business plugin, which is published in the anthropics/knowledge-work-plugins GitHub repository. Its work opens with Phase 1, a role intake. In this phase Claude gathers everything it needs to know about the position being filled, and it does so before any research or writing starts. The intake is described in the file `small-business/skills/job-post-builder/reference/role-intake.md`.